**Three approvals compared: match, fiat alignment and ERP sync**

In the TRES Finance plugin for Claude Code, the tres-invoice-bill-matching skill can make three writes when it pairs a ledger transaction with an ERP invoice or bill. It treats them as three separate consents.

| Write | Mutation | When consent is asked |
|---|---|---|
| Match | `matchApAr` | After the summary table: "Apply these changes to {orgName}?" |
| Fiat alignment | `setManualFiatValue` | Before the summary, when the amounts disagree |
| ERP sync | `syncSpecificTransactions` | Before the sync call, every time |

**Match.** A yes to the apply question covers the match and nothing more. An opening request that said "sync to QBO" does not count as approval for the other writes, because the user made it before seeing the actual match details.

**Fiat alignment.** This write sets the sub-transaction's `fiatValue` to the invoice or bill's `origAmount` so the item closes fully. The question arises when `fiatValue` is null, is 0 or differs from `origAmount`, and it is skipped when the two agree. It has no default. Claude is told never to run `setManualFiatValue` without a clear yes, even if the request implied closing the invoice, because alignment is a distinct write. Declining does not block the match, though the invoice or bill may remain partially paid.

**Sync.** The prompt is "Sync this transaction to {erpName} now?", and a yes leads to `syncSpecificTransactions(transactionIds: $txIds, entitySourceType: $entityType)`, with `entitySourceType` mirroring the `entityType` of the match call. The skill's reason for this extra gate is that a sync is visible in the ERP and harder to undo than the match.